Calls to the Azure Instance Metadata Service don't work from Container Apps, Functions or App Service, so a workload there needs a different route to the managed identity token that it exchanges for Claude API access. Two environment variables supply it. The value of `IDENTITY_HEADER` goes into a request header named `X-IDENTITY-HEADER`, the request specifies `api-version=2019-08-01`, and the URL to call is read from `IDENTITY_ENDPOINT`.